**All I was handed is a `projects/.../cryptoKeys/...` path for an existing Cloud KMS key. How do I get it ready for Claude CMEK?**

That path is the key's full resource name, and it holds the project, location, key ring and key name you need:

```text
projects/<your-project-id>/locations/<region>/keyRings/<your-keyring-name>/cryptoKeys/<your-key-name>
```

To use the key as a customer-managed encryption key (CMEK) for Claude, first label it with your Anthropic organization ID in lowercase, shown here as `<ORGANIZATION_UUID>`:

```bash
gcloud kms keys update <your-key-name> \
  --project=<your-project-id> \
  --location=<region> \
  --keyring=<your-keyring-name> \
  --update-labels=anthropic-org-<ORGANIZATION_UUID>=true
```

Labels already on the key stay in place. Next, grant Anthropic's service account, `anthropic-cmek-client-us@gcp-anthropic-cmek-clients.iam.gserviceaccount.com`, the roles `roles/cloudkms.cryptoKeyEncrypterDecrypter` and `roles/cloudkms.viewer` on the key itself. Use only that address, never one that arrives by email or chat.